The practice profile of the `ai-governance-legal` plugin, from Anthropic's claude-for-legal repository, is the team's configuration file, kept at:

```
~/.claude/plugins/config/claude-for-legal/ai-governance-legal/CLAUDE.md
```

It is not static and improves as the plugin is used. The plugin's skills tell the user when an output relied on a default that should be tuned. There are three ways to update the profile: re-run setup, edit the file directly, or tell a skill to record a new position.